Between one tool result and the next tool call, Claude can pause to assess whether the result was any good, revise its plan, and only then act. Developers on the Claude API encourage this by asking in the prompt for reflection on result quality, planning and iteration inside the thinking, and the best next action afterward. Such reflection, together with complex multistep reasoning, is where thinking is especially helpful. Prompts can also steer the reasoning that comes before a response. The between-calls variety is known as interleaved thinking.